To tell Claude what values a JSON field should take during tool-based extraction, such as an allowed range, a maximum length or typical labels, write the guidance in plain language next to the field's type. An entity label field in Python can list examples this way:

```python
"type": {
    "type": "string",
    "description": "The entity type (e.g., PERSON, ORGANIZATION, LOCATION).",
},
```

The April 2024 Claude Cookbook recipe on JSON extraction also gives "0-100 (inclusive)" for a score and "One or two paragraphs max." for a summary. In each case the text lives in the property's `description` string within the tool's `input_schema`.